Service account impersonation is an advanced authentication case when calling Claude through Google Vertex AI from TypeScript or JavaScript. For this and similar needs, the application configures an `AuthClient` first and then hands the finished object to the Claude client, as in `new AnthropicVertex({ authClient, region: 'global', projectId: 'my-project-id' })`. The option that carries it in `@anthropic-ai/vertex-sdk` is named `authClient`.